`args`, paired with a full path to the program, is how a Claude Code hook should be written in the Enterprise Admin Console JSON (Claude Code 2.1.336 or later). With the hook in this form, Claude Code starts the program directly and involves no shell. A hook entry written this way:

```json
{
  "type": "command",
  "command": "/opt/corp/bin/license-scan",
  "args": ["--stdin"],
  "onFailure": "block"
}
```